When a board-game café retires a title from its shelves, the recommendation agent's note about that game should leave the active folder. The developer currently reads the note, writes a copy under an archive folder, and deletes the original, which takes three requests.

One request is enough in a Claude Managed Agents memory store (beta). The update call modifies an existing memory by ID, and giving it a new `path` renames or moves that memory. This Python call sends a formatting note to an archive path:

```python
client.beta.memory_stores.memories.update(
    mem.id,
    memory_store_id=store.id,
    path="/archive/2026_q1_formatting.md",
)
```

The café's script would pass something like `path="/retired/space_traders.md"`. Update accepts `path`, `content`, or both, so the same call can also rewrite the text to say the game is no longer available. Over HTTP, the endpoint is `POST /v1/memory_stores/{memory_store_id}/memories/{memory_id}`.